**`mcp-client-2026-11-21` cannot be combined with another MCP header**

`mcp-client-2026-11-21` is a beta header for the MCP connector, which links the Messages API to remote Model Context Protocol servers. It must be the only `mcp-client` header in the request. Pairing it with another, such as `mcp-client-2026-09-15` or `mcp-client-2025-11-20`, makes the API return a 400 error. Beta headers for other features can still be sent alongside it in `anthropic-beta`.